Complex video edits that a creator would normally perform by hand can be automated by an AI agent that is powered by Claude. That agent is Underlord, and it lives inside an editor built on one idea: editing video should work the way editing a document does, so that altering the words alters the footage. The company and product behind this text-driven approach is Descript.